"Prove it to me" is the test that one self-described AI skeptic applies to new tools, and she does not begin by assuming "This is going to save us all." She said she was convinced only after she personally saw the actual impact on her organization's work. The skeptic is Kristy Crabtree, who leads technology for programs globally at the International Rescue Committee and gave this account in a Q&A with Anthropic about a Claude pilot in Burkina Faso.